**`tool_result` leaves the turn open**

`tool_result` messages return a tool's output to Claude in the user role, yet they don't close the turn in progress. That matters on models whose default is to strip earlier thinking: Claude Haiku 4.5 and, on platforms that still serve them, Claude Sonnet 4.5, Claude Opus 4.1, Claude Opus 4 and Claude Sonnet 4. Thinking blocks written during a tool loop stay in context throughout the loop. Removal waits for a user message that isn't a tool result, and the prompt cache then misses from the first removed block.